An animal shelter's volunteer-reminder texts went out even though a coordinator had stopped the agent. A second coordinator still had the approval dialog open and clicked Yes a minute later.

The app uses a basic Python loop on Claude Managed Agents (beta). It listens only for `agent.custom_tool_use` events, which are calls to tools that run in your own system, and branches on `evaluated_permission`. On `allow` it runs the tool. On `ask` it gets a person's answer, sends `user.tool_confirmation`, and runs the tool if approved.

A loop like that has three gaps:

- If a call closes while someone is approving it, such as after an interrupt or another client's denial, the tool still runs.
- Confirmations for built-in and MCP tools go unanswered.
- Dropped streams and restarts aren't handled.

For production in Python, TypeScript, or Go, consider the SDK's tool runners, which reconnect for you.